Consultants at a small advisory firm often get accounts in their clients' Claude organizations. One of them, Wei, used Claude Desktop signed in to a client's Claude Enterprise organization and now can't switch back to the firm's organization on the same laptop. A colleague who never left the firm's configuration has no trouble.

The client has turned on the block on other accounts, and the firm, which uses the Enterprise Admin Console, hasn't. In that combination, a user who uses Claude Desktop signed in to the blocking organization can't then switch to the firm's organization on the same computer login. Devices already on the firm's configuration stay on it until their user signs out or switches away, which explains the colleague's laptop. The remedy is for the client's administrators to add the firm's ID to their **Allowed organizations** list.